Race week for a city marathon means matching 600 volunteers to water stations. The developer plans to host a small file server so an agent can pull the sign-up sheet and push back assignments.

Claude Managed Agents (beta) already provides that exchange through two directories in the session container. Files uploaded through the Files API and attached as session resources appear under `/mnt/session/uploads/`, where the agent can read them but not change them. Anything the agent writes to `/mnt/session/outputs/` is captured by the Files API automatically, so the app can list and download it afterwards. The sign-up sheet goes in through the first directory, and the assignment table comes out through the second.

One exception applies. A self-hosted sandbox, where tools run in a container on the developer's own infrastructure, has no `/mnt/session/outputs/`, so deliverables there must be collected another way.